**Q: I review junior analysts' models a lot. My understanding is that Anthropic's comps skill wants every typed-in number annotated, even assumptions. Right?**

Yes. The Excel formatting checklist of the comps-analysis skill in anthropics/financial-services says every hard-coded input cell, meaning a value typed in rather than calculated, should carry a comment. The comment gives either the exact data source or an explanation of the assumption. The skill's example of a sourced comment is "Q4 2024 10-K filing, page 42, line item 'Total Revenue'", and its example of an assumption is "Assumed 15% EBITDA margin based on peer median, company does not disclose". The checklist also asks for hyperlinks on cells where applicable, such as SEC filings, data provider pages and reports.